**Where do I hook in allow/deny logic for individual actions Claude takes, and is it the same hook for browser and desktop?**

Use the `confirm` constructor option. Both beta toolset classes in the Claude Python and TypeScript SDKs, browser and computer, accept it, and it's the callable that approves or refuses each call. With your own desktop driver class `MyDesktop`, it looks like this:

```python
desktop = MyDesktop(display, confirm=confirm)
```

On the computer side the callable works with little information. It's handed the tool and that tool's input, and never the screen. A `left_click` at some point might dismiss a dialog or send a message, and nothing `confirm` receives reveals which. Decide which tools need approval from the applications Claude can reach on that desktop.